**Two kinds of data in OpenRush: Google search results and your own accounts**

The Claude marketplace listing for OpenRush, a plugin for search engine optimization and competitor analysis, describes two kinds of data that Claude can reach through it.

**Search ranking data.** The listing says Claude can pull real ranking data from two places. One is live Google SERPs (search engine results pages), and the other is a full search index. Next to that ability, the listing names finding your competitors, finding keyword gaps and auditing a site for issues.

**Your own account data.** OpenRush also lets Claude read a user's Google Search Console, Google Analytics and Google Ads, according to the listing. The figures it names for those accounts are real clicks, sources, positions, spend and conversions.

| | Search ranking data | Your own account data |
|---|---|---|
| Origin | Live Google SERPs, a full search index | Google Search Console, Google Analytics, Google Ads |
| What the listing names | Real ranking data | Clicks, sources, positions, spend, conversions |

The plugin's tool list has three retrieval tools whose names refer to search, website analytics and ads: `get_search_performance`, `get_website_analytics` and `get_ad_performance`. It also includes `list_connections` and `list_websites`.